**Pre-launch checklist for an operations owner of a Claude deployment**

Work through each item that applies before traffic arrives.

**Spending**
- Measure typical prompts with token counting, which reports a message's tokens before it goes to Claude.
- Distinguish the two budgets. A task budget tells Claude its token allowance for a whole agentic loop so that it can plan to finish in time. A session budget is a hard limit in US dollars for one session, measured at public list prices. In Managed Agents the amount is in cents, so "500" means $5.
- Where exact control over prompt caching is wanted, place `cache_control` on individual content blocks as explicit cache breakpoints.

**Capacity and billing**
- Decide which requests use service tiers to draw on your organization's Priority Tier capacity.
- If customers will pay for their usage of your product through their own Claude organizations, set up linked billing (Messages API).

**Long Messages API responses**
- Confirm that the client consumes message streaming's server-sent events.
- Handle `stop_reason` `"refusal"`, which closes a stream halted by streaming classifiers over a possible policy violation.
- Consider Resumable Messages (a resumption token continues a long response) and message threads (only new messages are sent, for faster time to first token).

**Enterprise Frontier Safeguards, if your organization is eligible and uses it**
- It gives ZDR (Zero Data Retention) on Claude's most capable models. Provide storage you own for Sealed Safety Data, the encrypted prompt and response copies.
- Staff a review team for cases flagged by automated safety monitoring, since Anthropic Human Review is always off.
- Connect tooling to the Safety Cases API to list cases, read flagged messages and respond.
- Offering the safeguards to your eligible customers requires being an approved company.